**`refusal` as a `stop_details.type` value**

`refusal` appears in `stop_details.type` on an idle event, and an idle is the only place a Claude Managed Agents session with async tools reports one. Check each idle, including those with `requires_action`, and read `session.error` events too. In Python:

```python
if event.type == "session.error":
    print(f"Session error: {event.error.message}")
elif event.type == "session.status_idle":
    if event.stop_details:
        print(f"Stopped early: {event.stop_details.type}")
```

The idle might never come. A `running` session that has gone quiet can need a `user.message` or a `user.interrupt`.